Reaching your plan's limits sooner than you did with chat alone can be an effect of background work. The morning brief and the periodic check-ins on your connected apps happen without a message from you, yet they count against the plan just the same. Both come from Claude Duet, the proactive agent in research preview, which draws on your plan's limits. For details on pricing and usage limits, see the help center.